**Worked example: will the next document fit under the Claude API limits?**

A summarization worker has just received a Claude API response and is about to send a document of about 41,800 uncached input tokens. No workspace limits apply. Here is an excerpt of the response headers, with invented values:

```
anthropic-ratelimit-requests-limit: 1000
anthropic-ratelimit-requests-remaining: 612
anthropic-ratelimit-input-tokens-limit: 2000000
anthropic-ratelimit-input-tokens-remaining: 42000
anthropic-ratelimit-output-tokens-limit: 400000
anthropic-ratelimit-output-tokens-remaining: 310000
anthropic-ratelimit-tokens-remaining: 352000
```

**Step 1: sort the headers.** They show the enforced limit, current usage and reset time for `requests`, `input-tokens`, `output-tokens` and `tokens`. Each group has `-limit`, `-remaining` and `-reset` members; the excerpt leaves some out.

**Step 2: read the ceilings.** A `-limit` value is the maximum allowed within any rate limit period: 1,000 requests, 2,000,000 input tokens and 400,000 output tokens. `anthropic-ratelimit-tokens-limit`, not shown, does the same for tokens.

**Step 3: check requests.** The worker has 612 requests left before being rate limited.

**Step 4: interpret the combined figure.** With no workspace limit applying, `anthropic-ratelimit-tokens-remaining` is input and output added together: 42,000 + 310,000 = 352,000. The `tokens` group follows the most restrictive limit in effect, so after exceeding a workspace's per-minute token limit it would show that workspace's values.

**Step 5: allow for rounding.** Token `-remaining` values are rounded to the nearest thousand. A reading of 42,000 could stand for 41,600, which is less than the document needs. The apparent 200-token margin is smaller than the rounding, so the worker pauses before sending.